**I've worked with e-signature tools for years and always ask the same thing: what evidence comes attached to the finished document? How does RIA Sign handle that?**

Each document completed through RIA Sign, the WhatsApp signing plugin in the Claude marketplace, gets a certificate page. That page has four elements: an audit trail, an RFC 3161 timestamp, a server signature, and a public verification link. The certificate page is tied to completion, so it applies to every completed document. You can retrieve the signed PDF from Claude, and the plugin's tool list includes `download_signed_pdf`. The RIA Sign listing also states that signatures follow Brazilian law at the simple or advanced level.